**Fetching the next batch of skills from the Claude API**

When one call to the Claude API's `GET /v1/skills` (List Skills) does not return every skill, its response includes a string token in `next_page`. To continue, a client copies that token into the following request. The query parameter that receives it is `page`, which is optional and takes a string token rather than a page number.

```
GET /v1/skills?page=<value of next_page from the previous response>
```